The sign-in addresses for a quarry operator's equipment-hours MCP server are stored on its Claude Enterprise connector, entered by an Owner during the MCP tunnel pilot. The identity team now wants those addresses published in the discovery documents, and the developer plans to flip a switch off and move on.

That pilot used **Tunnel OAuth configuration**, a connector setting whose values are fixed once the connector is added. The new plan is split metadata, where the authorization server's metadata and the MCP server's `/.well-known/oauth-protected-resource` send Claude to a tunnel hostname. After both documents are edited, the developer asks an Owner to remove the connector and add it again with the setting off. The 5-minute wait that works for other existing connectors doesn't apply to this one. Members have to connect again after the change, so the developer should warn the site managers first.